**Some curl snippets for starting a Claude Managed Agents session include `"version": 1` next to the agent ID and others skip it. Is one of them a typo?**

Neither is a mistake. On `POST /v1/sessions` under the `managed-agents-2026-04-01` beta, the object form of the `agent` field works with or without `version`. Leaving it out looks like this:

```json
"agent": { "type": "agent", "id": "agent_abc123" }
```

Including it looks like this:

```json
"agent": { "type": "agent", "id": "agent_abc123", "version": 1 }
```

A plain string, `"agent": "agent_abc123"`, is accepted as well. Whichever form you send, the ID has to belong to an agent that already exists, so call `POST /v1/agents` first and use the `id` it returns.